**Where a Workspace's data is stored geographically**

The region that holds an Anthropic Workspace's data cannot be changed once the Workspace exists, and just one value is available for it: "us". This storage region is separate from the attributes for inference geos. In the `anthropics/anthropic` Terraform provider, the `anthropic_beta_workspace` data source reports it as the string `data_residency.workspace_geo`.

```hcl
data "anthropic_beta_workspace" "ws" {
  workspace_id = var.workspace_id
}

locals {
  region = data.anthropic_beta_workspace.ws.data_residency.workspace_geo
}
```